**`AnalyticsSkillOfficeMetrics` and `AnalyticsSkillOfficeProductMetrics` (Claude Analytics API)**

`AnalyticsSkillOfficeMetrics` is an object in the Claude API's organization Analytics group. It holds Office Agent activity metrics for a single skill on a given day, broken out by Office product. `AnalyticsSkillOfficeProductMetrics` is the narrower object: it holds Office Agent activity metrics for a single skill on a given day within one Office product. Both are scoped to one skill and one day, and they differ in product coverage.